**Skills over MCP: what they suit**

Skills served through the Model Context Protocol (MCP) Skills extension are useful for reusable workflows that combine several tools or need supporting references. Code review and document processing are typical cases. A skill here is a directory with a `SKILL.md` file and optional supporting files. Serving it over MCP keeps the instructions with the service they describe, and it lets a client discover workflows from metadata and load the instructions and supporting files only when they are needed.